Members' chats, files, projects, artifacts, and session transcripts in a Claude Enterprise organization can be read by an Enterprise Admin API key under a stated condition: the Compliance API is enabled. One scope that opens this content is the audit scope, `read:org_audit`. Selecting it for a security audit therefore gives the key visibility into members' conversations and uploads, beyond lists of members and settings.